# Support reply: "claude.ai won't take my whole 60-page catalog"

Thanks for writing. On claude.ai, a message holds 20 images at most, each up to 10 MB, so 60 page scans cannot go in at once. The Claude API offers more room.

**How many fit.** An API request can include 600 images, or 100 if the model has a 200k-token context window. Total request size can stop you sooner: it is 128 MB on the first-party Claude API, and other platforms define their own limits. Uploading scans through the Files API and citing each `file_id` keeps the payload small. Shrink large scans beforehand, since many big images can fail below 600 even then. With more than 20 images, keep both dimensions at 3,000 px or less.

**How to arrange them.** Place the pages in a single `user` message, where they are analyzed together as a sequence. In the Python SDK, given a list `file_ids` from your uploads:

```python
import anthropic

content = []
for n, file_id in enumerate(file_ids, start=1):
    content.append({"type": "text", "text": f"Image {n}:"})
    content.append({"type": "image", "source": {"type": "file", "file_id": file_id}})
content.append({"type": "text", "text": "Which products appear on more than one page?"})

client = anthropic.Anthropic()
message = client.messages.create(
    model="claude-opus-5-6",
    max_tokens=1024,
    messages=[{"role": "user", "content": content}],
)
```

Each label sits just before its image and the question closes the list, so you can later ask about "Image 14" by name.

**Adding pages afterward.** When a supplement arrives, put only its scans in a new `user` turn of the same conversation, labeled the same way. Images from earlier turns stay accessible, so "Do these repeat anything from the first catalog?" needs no duplicates in that turn.